**`BetaSpendLimitIncreaseRequestResolvedBy`**

`BetaSpendLimitIncreaseRequestResolvedBy` belongs to the Claude API's beta organization types for spend limit increase requests, and it identifies who approved or denied a request. Its value is either a `BetaSpendLimitUserActor` or a `BetaSpendLimitScopedAPIKeyActor`. Those are the same two alternatives that `BetaSpendLimitIncreaseRequestActor` uses for the request's submitter, but this type refers to whoever decided the request.

```
BetaSpendLimitIncreaseRequestResolvedBy = BetaSpendLimitUserActor or BetaSpendLimitScopedAPIKeyActor
```